**Weird one: the session ran to the end, yet nothing was written to Notion. Could the vault credential be bad even though nothing halted?**

It could. In Claude Managed Agents (beta), an invalid credential in a vault (the credential store attached to a session) doesn't block the session. The problem surfaces as an authentication or downstream error that is emitted during the session, and the session carries on.

So a session that keeps running is no evidence that its credentials worked. Look through what the session emitted for an authentication error or an error from Notion. Nothing would have flagged the value earlier, because credentials are stored as provided and go unvalidated until session runtime. If the key is wrong, update the secret value on the existing credential.